**Q: Someone told me 21 CFR 820 is what the Clinical Trial Protocol skill checks for device identifiers. Did they get that right?**

They mixed up two entries. In the device resource table of the Clinical Trial Protocol skill in anthropics/healthcare, device identifiers come from GUDID, at https://accessgudid.nlm.nih.gov/. The regulation 21 CFR 820, labeled QSR, is listed for quality system requirements. A third entry in the same "Other" category, 21 CFR 800-1299, covers general device regulations. These three sit alongside the table's categories for classification, the 510(k), De Novo and PMA pathways, and IDE/Clinical matters.